`ServiceAccountWorkspaceMember` is the object that the Claude API's Add Workspace To Service Account endpoint returns. Its `type` is `"service_account_workspace_member"`. The remaining fields are `created_by_actor_id`, `implicit`, `service_account_id` (a tagged ID of the form `svac_...`), `workspace_id` (a tagged ID of the form `wrkspc_...`) and `workspace_role`. A 200 response has this shape:

```json
{
  "created_by_actor_id": "created_by_actor_id",
  "implicit": true,
  "service_account_id": "service_account_id",
  "type": "service_account_workspace_member",
  "workspace_id": "workspace_id",
  "workspace_role": "workspace_admin"
}
```